Suppose a finding earned a patch in one fix run of the Claude Security plugin for Claude Code and is declined in a later one. Its old patch does not linger in `patches/` as a file missing from the index. Any leftover `F<n>.patch` or `F<n>.md` not rewritten by the current run gets deleted, while files with other names stay exactly as they were. This check happens on each run and is done by the script `patch_artifacts.py`.